Claude Code cloud sessions, which run on cloud infrastructure, can be launched from several surfaces:

* **Browser**: claude.ai/code, also known as Claude Code on the web
* **Mobile**: the **Code** tab of the Claude app
* **Desktop app**: pick an environment under **Cloud** in the environment selector when starting a session
* **Terminal**: the `--cloud` flag of the Claude Code CLI, signed in to the same claude.ai account

The terminal form takes a task description:

```bash
claude --cloud "Fix the authentication bug in src/auth/login.ts"
```